**Connector**

A connector is an MCP server that was added to your claude.ai account and not configured in Claude Code. MCP servers are one of the ways Claude Code is extended. After you sign in to Claude Code with that claude.ai account, your connectors appear in `/mcp` next to the servers you added locally. Organizations can also provision connectors and set per-tool controls on them.